# How a Claude for Government session ends in Claude Desktop

Agency staff who use Claude Desktop connected to Claude for Government work inside a signed-in session, and that session does not last forever. Three common events end it:

1. **Inactivity.** The **Session idle timeout** setting controls how long a session can sit unused before it ends.
2. **Age.** If a **Maximum session length** is set, the session ends when it reaches that length.
3. **Sign-out.** Either the user or an administrator can sign the session out.

Leaving Claude Desktop open does not by itself keep a session alive, so a user can return to a running app and find the session gone.

The app signals an ended session in a few ways. It may show a **Sign in again** button beside a message such as **Your session has expired** or **Couldn't verify your sign-in**. A device that was already set up may also open straight to the sign-in screen. In each case the user signs in again.

Older releases can present the same event differently. On Claude Desktop versions earlier than 1.34493.0, an ended session can appear as a **Configuration sync issue** banner. Versions earlier than 1.32352.0 also show that banner when they ask for the **Apply settings from your organization?** approval, along with the text "bootstrap response is missing required field(s): inferenceGatewayBaseUrl". For either case, update the app to the latest version, then sign in again or answer the prompt.

When people are asked to sign in more often than the agency intends, a tenant administrator or organization owner should review **Session idle timeout** and **Maximum session length** on the Config page of the Claude for Government portal.